**Otto Travel: business travel inside Claude**

Otto Travel is a plugin listed in the Claude marketplace at claude.com/marketplace/plugins/otto-travel. Its tagline is "Plan, book, and manage business travel," and its listing says that it books business flights and hotels right inside Claude.

The listing describes work that covers a booking before and after it is made. Otto searches for options, compares them and completes the booking in the conversation. When plans later shift, Otto handles the changes as well. The traveler therefore goes from a search to a finished reservation, and then to any revision of it, by talking with Claude.

Two features concern information about the traveler that carries over from one trip to the next.

The first is travel preferences. Under the heading "Remembers how you travel," the listing says that a user tells Otto their seat, cabin, airline or hotel brand once, and Otto saves these for future searches. A traveler who states a preferred airline on one trip has that choice stored for the searches that follow.

The second is loyalty numbers, meaning a traveler's membership numbers in loyalty programs. According to the listing, Otto adds them automatically to every reservation.

These two features apply at different stages of a booking. Saved preferences are kept for searches, the stage at which Otto is finding options, while loyalty numbers are attached to the reservation itself.